**When "Show reasoning" has nothing to show**

A language-learning app displays Claude's reasoning in a collapsible panel above each answer. The code assumes the reasoning always comes first and the reply second, and it breaks when a learner asks, "What is the German word for squirrel?"

The app uses adaptive thinking on the Claude API (`thinking={"type": "adaptive"}`), where Claude decides whether reasoning is worthwhile. A factual question can come back with no thinking block. Raising effort, the setting for how readily Claude thinks, is no fix, because no level guarantees one. The decision also starts over on each request, so an earlier thinking block predicts nothing.

The code has to accept both kinds of response. In Python, it should select by type instead of position:

```python
for block in response.content:
    if block.type == "text":
        print(block.text)
```

The panel stays hidden when no thinking block arrives.